A manufacturer's self-hosted cluster signs workload tokens whose issuer reads `https://idp.plant.internal:8443`. Nothing outside the factory network can reach that address. The engineer building a maintenance-log summarizer on the Claude API assumes a public proxy for it is unavoidable.

Workload Identity Federation (WIF), which exchanges such JWTs for Anthropic tokens, can accept this issuer as it is. Its URL constraints (`https`, port `443`, public hostname) apply only to URLs that Anthropic connects to. In three configurations for the JSON Web Key Set (JWKS), the issuer's signing keys, Anthropic never fetches `issuer_url`: `explicit_url` mode, `inline` mode, and `discovery` mode when `jwks.discovery_base` is set.

In those cases Anthropic only compares `issuer_url` with the JWT `iss` claim as a string, so an internal hostname or non-standard port is allowed. The engineer picks one of the three configurations and registers `issuer_url` with exactly the string that the tokens carry in `iss`.